**Which token statistics need a `null` check? (TypeScript Agent SDK)**

Code reading token statistics in the Claude Agent SDK for TypeScript can rely on `input_tokens` and `output_tokens` being numbers. It should check for `null` on `cache_creation_input_tokens`, `cache_read_input_tokens`, `cache_creation` (which holds `ephemeral_5m_input_tokens` and `ephemeral_1h_input_tokens`), `server_tool_use`, `service_tier`, `speed`, `inference_geo`, `iterations`, `output_tokens_details` and `fallback_credit`. The `@anthropic-ai/sdk` package names this shape `BetaUsage`, while the Agent SDK names it `Usage`.

```typescript
function oneHourWrites(usage: Usage): number | null {
  return usage.cache_creation === null
    ? null
    : usage.cache_creation.ephemeral_1h_input_tokens;
}
```